Two engineers at a legal-billing startup are reviewing a pull request that moves their time-entry cleanup job to the newest request format. In staging, every call fails with a 400 error. One engineer suggests resetting the job's randomness setting to its default value and leaving the field in place.

That reset doesn't address the cause. The pull request switches the job to Claude API version `2026-10-21`, which removes the request parameters `temperature`, `top_p` and `top_k`. Under that version, a request that sends any one of them returns a 400 error. The removal comes from the API version, so it covers every model, and the exception for default values belongs only to earlier API versions.

The fix is to delete all three fields from the request, including any copy that a shared helper adds, and to describe the desired behavior in the prompt.